Google Cloud support for Claude Managed Agents self-hosted sandboxes comes through Claude Models on Google Cloud (Anthropic managed), in beta and for all models. One condition is attached. The environment worker, the process on your infrastructure that claims queued sessions and runs their tool calls, is code you write yourself instead of a prebuilt worker. It calls the Environments Work endpoints directly and authenticates with Google Cloud credentials.